Counting every match is slow in Tomasz's product database, so his MCP server stops searching once it has a handful of part numbers to suggest. He knows that further matches exist but not how many, and he wants the client to be aware that the list is incomplete.

For this case the Model Context Protocol 2026-07-28 schema offers `completion.hasMore`, an optional boolean in the `CompleteResult` that answers a `completion/complete` request. It indicates whether there are additional completion options beyond those in the current response, even if the exact total is unknown. Because the `total` count is optional too, Tomasz can leave it out and set only the flag:

```json
{
  "resultType": "complete",
  "completion": {
    "values": ["AX-100", "AX-110", "AX-120"],
    "hasMore": true
  }
}
```